**`/code-review` in Claude Code**

`/code-review`, a bundled Claude Code skill with the alias `/review`, looks for correctness bugs. By default it reviews the current diff, and you can pass a PR number, a branch, or a path as the target instead. It accepts one of `low`, `medium`, `high`, `xhigh`, `max`, or `ultra`. Choosing `ultra` runs a deep cloud review.

```
/code-review high 1234
```

This example reviews pull request 1234 at the `high` level.